**Text appended to an interrupted wait answer (async tools, Claude Messages API)**

The wait answer is the `tool_result` that an application sends for Claude's `wait` call. When a user message ends a held wait and an async call stays running, Anthropic recommends adding a space and then this text to the end of the answer's `content`:

```text
If a message from the user follows that you have not answered and it needs a tool call, make that call now. Otherwise write your reply in a response with no call, even if you can only say that the work is still running. Do not call wait in that response.
```

The user's own text goes last in the same message, after any late results.